`privacy-legal`, `commercial-legal` and `corporate-legal` are three of the practice-area plugins in Anthropic's Claude for Legal. The `privacy-legal` plugin is for privacy lawyers and DPOs (data protection officers), and its first command is `/privacy-legal:use-case-triage`. Commercial and contracts lawyers are served by `commercial-legal`, which starts with `/commercial-legal:review`. The third, `corporate-legal`, is meant for corporate and M&A lawyers and begins with `/corporate-legal:diligence-issue-extraction`.